Enabling a group in the Telegram plugin for Claude Code means supplying a number that Telegram's interface never displays. Running `/telegram:access` after adding your bot to the group lists recent dropped-from groups, which reveals it. Alternatively, @RawDataBot can join the group for a short time and output a JSON blob that contains the chat ID. The number sought is negative and begins with `-100`, as in `-1001654782309`; it is the supergroup ID.